Before recommending an agent platform, a software architect at a travel booking company asks two questions: which AI runs the agents, and do they know anything about her company's systems or only about programming in general? The Claude Marketplace listing for Cosmos by Harness answers both. Claude powers the agents in this software factory platform, which carries engineering work from ticket to production. The listing also says the agents are grounded in three kinds of material belonging to the customer: the customer's own codebase, its tickets, and its software delivery knowledge. In the architect's case, the agents would be working from her company's code, from the tickets her teams file, and from what the company knows about delivering its software, with Claude as the AI behind them.